**Stocking up for a seasonal business**

Gus leads summer hiking tours and uses Claude Pro heavily for a few months a year. He is thinking of prepaying a large balance for extra usage and drawing it down over several seasons.

That balance would be usage credits, which let Pro, Max, and Ultra subscribers continue past plan limits at standard API rates, and the purchase date matters. Generally, usage credits purchased on or after December 7, 2026 expire 12 months after the purchase date. The rule applies to one-time purchases, usage bundles, and auto-reload purchases, and any unused credits are removed from the balance when they expire. Credits purchased before December 7, 2026 don't expire.

Expiration dates may vary in certain countries, as described in Anthropic's Consumer Credit Terms. Gus sees the expiration date for a purchase before he confirms it.